**`helm uninstall` and session sandboxes**

`helm uninstall` doesn't stop the sandboxes that the dispatcher made for self-hosted Claude Managed Agents sessions on Kubernetes, and those sandboxes lose their network access. Delete the sandboxes before you uninstall the charts. If a tool such as Argo CD manages the deployment, turn off its automated sync permanently. With a storage class whose reclaim policy is `Retain`, the disks behind the deleted volumes stay until you delete them.